**Q: I'm new on this team, and people keep mentioning "PR Steward." What does it actually do?**

PR Steward is an agent, covered in the Claude Code docs, that works on the GitHub pull requests you open. It operates in repositories where it has been turned on.

Its job has three parts. When reviewers leave feedback, PR Steward pushes commits to address it. When checks fail, it tries to fix them. When your branch has merge conflicts, it tries to resolve those too. The last two are attempts, so a fix isn't guaranteed. You can tell PR Steward what to work on, and you can turn it off for yourself.